`Get` and `Delete` on `client.Beta.Organization.ClaudeTag.Bundles.Targets` handle a single target of a Claude Tag bundle. Both are beta methods of the Anthropic Go SDK, both take a `targetID` string, and both use `/v1/organizations/claude_tag/bundles/{bundle_id}/targets/{target_id}`, one with GET and one with DELETE. `Get` returns `*anthropic.BetaClaudeTagBundleTargetUnion`, and `Delete` returns `*anthropic.BetaClaudeTagDeletedBundleTarget`.

```go
client.Beta.Organization.ClaudeTag.Bundles.Targets.Get(ctx context.Context, targetID string, params anthropic.BetaOrganizationClaudeTagBundleTargetGetParams) (*anthropic.BetaClaudeTagBundleTargetUnion, error)
client.Beta.Organization.ClaudeTag.Bundles.Targets.Delete(ctx context.Context, targetID string, params anthropic.BetaOrganizationClaudeTagBundleTargetDeleteParams) (*anthropic.BetaClaudeTagDeletedBundleTarget, error)
```